An in-house legal team that wants non-disclosure agreements screened against its own standards can set those standards down as an NDA playbook in local settings, such as a file named `legal.local.md`. The playbook should cover which provisions are prohibited, which carveouts are required, what term lengths are acceptable, the mutual vs. unilateral requirements, and any requirements specific to the organization. Claude is directed to look for this playbook by triage-nda, a skill in the Legal plugin from Anthropic's anthropics/knowledge-work-plugins GitHub repository.